The Claude for Manufacturing `onboarding` skill allows a commercial rate that the user typed to be shown once, in the internal rates section of the approval draft. It is not to appear in the sentence asking for the yes, the confirmation after the write, the setup summary, the config profile page or the gaps list. Before sending, Claude checks the reply for any typed rate number outside that internal section and rewrites the reply if one is there.